**I pulled a plugin from our Claude Tag Bundle. Is it now gone from every session, including ones in progress?**

Don't count on that. With the Claude Tag API (beta, Claude Enterprise organizations only), a change made through Update Bundle Plugins applies to sessions that start after the update, and those use the new list. A session that was already running might keep the plugin you removed.

Additions are more definite: a session that keeps running doesn't gain a plugin added after it started. To verify either kind of change, check a session that began after your update, because an older one can still reflect the earlier plugin list.